`sdk_mcp_manifests_parked` is an optional field of `SDKControlInitializeResponse` in the TypeScript Agent SDK, and `sdkMcpServerManifests` is a field of the `initialize` request. Both exist for SDK MCP servers, the in-process servers that an app creates with `createSdkMcpServer()`. Application code neither sets nor reads either of them. The response field maps string keys to one of five values:

```typescript
sdk_mcp_manifests_parked?: Record<
  string,
  | "parked"
  | "already_connected"
  | "protocol_version_mismatch"
  | "malformed"
  | "not_honoured"
>;
```